**Q: Claim charts are a patent thing, so the claim-chart tool in Claude's Litigation Legal plugin is useless for my civil cases, isn't it?**

No, it handles civil cases too. The `claim-chart` tool in the Litigation Legal plugin builds or reviews what its Claude marketplace listing calls an element chart, and that term covers two kinds. One is a patent claim chart, which can be for infringement, invalidity or review. The other is a civil element chart, available for any cause of action or defense. The listing says that every cell is pin-cited, meaning cited to a specific location, and that the tool includes gap detection. Because it reviews charts as well as building them, an existing chart can also be brought to it.